**Q: Should the examples in my Claude prompt all be alike or all be different?**

Some of each. Keep the format and tone the same in every example, and vary everything else. The reason is that Claude can copy anything your examples have in common, so the shared qualities should be the ones you want repeated.

Suppose your app on Claude Platform drafts short, plain-text replies to coffee reviews, signed by a roaster named Sam. Every example reply should be short, plain, and signed Sam. The products, ratings, and kinds of review should differ: one customer waited nine days for a Kenya coffee, and another wrote only "Meh." about an espresso.